`cma-egress` is the egress gateway for self-hosted Claude Managed Agents. It ships in the release archive and runs as a proxy between your sandboxes and the internet. The gateway is off by default. Your server accepts environment variable credentials, which leave only a placeholder for the secret in the sandbox, only while the gateway is on.